To get a personal widget onto the Home Screen of an iPhone, iPad, or Android device, a person on a Pro, Max, or Ultra plan can request it in conversation. Updating the Claude mobile app comes first. After that, the person asks Claude in a chat to make the widget. This is how the beta feature that the Claude changelog announced on December 14, 2026, as "Ask Claude for a Home Screen widget" gets started.